**Chromium's `--no-sandbox` flag in Claude Code sandboxed commands**

`--no-sandbox` is a Chromium flag that turns off Chromium's own sandbox for web content. It is the fix when Chromium exits with `No usable sandbox!` inside a command that Claude Code runs under Bash sandboxing on Linux or WSL2. Chromium creates user namespaces, and programs that do so can fail in a sandboxed command on those platforms. Pass the flag to Chromium, keeping in mind that web content then runs without Chromium's sandbox.